Priya writes backend services in VS Code with Claude Code. Whenever one of her MCP servers (the connections that give Claude external tools) dropped or needed a new sign-in, she switched to a terminal to sort it out.

Claude Code 2.1.70 (March 6, 2026) added a native MCP server management dialog to VS Code. She types this in the chat panel:

```
/mcp
```

From that dialog she can enable or disable servers, reconnect them, and manage OAuth authentication without switching to the terminal.

Two other VS Code additions arrived in the same version. A spark icon in the activity bar lists all Claude Code sessions, and each one opens as a full editor. Plans gained a full markdown document view, where Priya can add comments to give Claude feedback on what it proposed.